**Q: I'm new to running Claude on GitHub. Is there somewhere I can find whole workflows to copy, rather than piecing one together from option lists?**

The file to read is `docs/solutions.md`, titled "Solutions & Use Cases", in the GitHub repository anthropics/claude-code-action. Claude Code Action is a general-purpose action for GitHub pull requests and issues that can answer questions and implement code changes. The guide offers complete, ready-to-use solutions for common automation scenarios with it. Each solution comes with three things: working examples, configuration details, and the outcome you should expect. The automatic pull request review solution, for instance, gives a full YAML workflow, a short list of key configuration points, and a statement of the output that should appear on the pull request.